Factual correctness is a success criterion for legal summaries produced by Claude: the summary should accurately represent the facts, legal concepts, and key points in the document. Legal precision is a separate criterion. It requires terminology, along with references to statutes, case law, or regulations, to be correct and aligned with legal standards. Together they give two distinct ways to check accuracy.